One shell tool carried a photo studio's agent surprisingly far. It resized images, sorted shoots into folders and zipped galleries without anyone writing code for those jobs. Then the studio asked for a record of every gallery removed, and the developer found nothing to attach that record to.

Both outcomes follow from how a bash tool works for an agent on the Claude API. Its strength is breadth: Claude can perform almost any action through it. Its cost falls on the harness, the code that handles Claude's tool calls, which receives only a command string and has no action-specific hook to intercept, gate, render or audit.

The developer keeps bash for resizing and sorting, and promotes gallery removal to a dedicated tool whose typed arguments the harness can log.